**Sign-in to Claude Desktop fails behind a firewall**

A "couldn't verify your browser" message at sign-in can mean that the firewall is blocking the hCaptcha check, which needs `hcaptcha.com` and `*.hcaptcha.com`. A check that appears before a claude.ai page loads and never completes, even on the sign-in page, points to the Cloudflare host `challenges.cloudflare.com`. Neither of the two Anthropic host allowlists for Claude Desktop contains these third-party entries, so an administrator adds them to whichever list is in use. Separately, the fonts and JavaScript libraries used by Artifacts can come from third-party hosts too.